**Briefing: the YouTrack plugin for Claude**

*What it is.* The YouTrack plugin is an entry in the Claude marketplace, where it carries the tagline "Plan and track work in YouTrack" and an "Add to Claude" link. It connects Claude to YouTrack, where a team's work is recorded as issues and its written reference material as knowledge base articles.

*What it covers.* According to its marketplace listing, the plugin lets Claude find and summarize issues, create and update work, and manage assignees, links, tags and comments. The same listing names logging time and searching or updating knowledge base articles.

*What it needs.* One prerequisite is stated for the plugin: "Requires automatic OAuth client registration in YouTrack." OAuth is an authorization standard, and the condition applies to the YouTrack side of the connection.

*How it finds projects and people.* The plugin exposes its functions as tools, which are named operations that Claude can call. Of the 23 tools listed, six deal with projects, users and groups rather than with issues or articles:

- For projects, the tools are `find_projects` and `get_project`.
- For users, the tools are `find_user` and `get_current_user`.
- For groups of users, the tools are `find_user_groups` and `get_user_group_members`.

All six names begin with `find_` or `get_`, which marks them as lookup tools. The other 17 tools work on issues, logged time and knowledge base articles.